**Word, Excel, or PowerPoint attachments that Claude can't read**

Suppose a Claude for Government user on Windows attaches an Excel workbook in Chat in Claude Desktop, and Claude can't read it while Chat shows no preview. The same limit covers Word and PowerPoint attachments, which the user has to view in their own apps. This happens when the virtual machine that Claude Desktop manages is absent, for example because an administrator set **Claude Desktop home** to **Chat only**.